Every sprint, Kenji copies tickets out of his team's tracker by hand, checks each engineer's calendar for vacations, and pastes the finished plan into the team channel. He manages product for an internal tools group and would like the planning assistant to reach those systems directly.

The `/sprint-planning` skill in Anthropic's product-management plugin (repository anthropics/knowledge-work-plugins) calls this its "supercharged" mode, and it applies only when tools are connected. Each connection adds something specific. A project tracker lets the skill pull the backlog, create the sprint and assign items. A calendar lets it account for PTO and meetings in capacity. Chat lets it share the sprint plan with the team. Without these connections the skill still works in standalone mode. The plugin's CONNECTORS.md file is where Kenji can check which tools are connected.